**Which OAuth scopes cover managing who belongs to a Zoom Phone call queue: seeing members, adding them, removing them?**

The Zoom plugin's granular scopes reference (the plugin is partner-built, in anthropics/knowledge-work-plugins) uses three scope names for call queue members, and each takes an `:admin` or `:master` suffix:

- List call queue members: `phone:read:list_call_queue_members`
- Add members to a call queue: `phone:write:call_queue_member`
- Unassign a member and Unassign all members: `phone:delete:call_queue_member`

A full scope therefore looks like `phone:write:call_queue_member:admin`. The list scope is plural (`members`), while the write and delete scopes are singular (`member`). Removing one member and removing all of them use the same delete scope.